`retrieve_advanced` in the Claude Cookbook guide "Enhancing RAG with contextual retrieval" (September 13, 2024) returns three Python values: `final_results, semantic_count, bm25_count`. Each item of `final_results` is a dict with `chunk`, `score`, `from_semantic` and `from_bm25`. The two counts show how much semantic search and BM25 keyword search each contributed to the top `k`.

```python
if is_from_semantic and not is_from_bm25:
    semantic_count += 1
elif is_from_bm25 and not is_from_semantic:
    bm25_count += 1
else:  # it's in both
    semantic_count += 0.5
    bm25_count += 0.5
```